**Q: Claude seems to request fewer tools at once in my app than I'd expect. I send each tool result back as its own user message because it feels tidier. Could that matter?**

It could, and it's a common reason Claude makes fewer parallel tool calls, meaning several `tool_use` blocks in one Messages API response. When each `tool_result` arrives in its own user message, the conversation reads as if Claude had asked for one tool at a time.

Put all the results for a response into one user message, which keeps Claude calling tools in parallel. In Python, with `resp` as Claude's response and `results` as the list of `tool_result` blocks:

```python
messages.append({"role": "assistant", "content": resp.content})
messages.append({"role": "user", "content": results})
```